**Q: I recall the litigation-legal intake suggesting two weeks for a payment demand and only a week for a cease-and-desist. Do I have that correct?**

You do. The demand-intake skill in the litigation-legal plugin of Anthropic's claude-for-legal repository gives three common response windows, meaning the time the recipient gets to respond: 14 days for payment demands, 30 days for cure and 7 days for cease-and-desist. The skill presents these as common figures, and it adds that the contract or protocol may set the period. The window is one of the questions in its "Posture for this matter" step, where the user is asked what is reasonable given the claim.